Protecting the default branch is part of giving Claude Code's Code Review instructions meant for reviews alone. Certain instructions work only when they come from the root file and the default branch is protected. The order to follow is to place `REVIEW.md` in the top-level directory of the repository, merge that change, and afterward turn on protection for the default branch.